Two engineers at a property management company disagree about their maintenance agent's growing bill. Tomás points to old lookup results that nobody needs anymore. Hana points out that the agent's earlier decisions still matter, but the history takes up too much room.

They are describing two different problems, and the Claude API has a server-side tool for each. Context editing drops content once it is stale: an edit such as `clear_tool_uses_20250919` removes older tool results and leaves a short placeholder. Compaction, the `compact_20260112` edit, compresses content that is still relevant but too bulky to keep verbatim, shrinking the whole conversation once it gets too long.

Tomás's stale lookups suit context editing, and Hana's long but useful history suits compaction. Both edits go in the `context_management.edits` array on `client.beta.messages.create` in the Python SDK, with the `context-management-2025-06-27` beta. Compaction also passes `compact-2026-01-12`.